**Q: If the `for` loop over my event stream exits cleanly, with no exception, can I mark the turn as finished? This is Claude Managed Agents with async tools.**

A clean exit proves nothing about the turn. Streams end in two ways that have no connection to the agent being done: the connection can drop, and the server can close the stream without an error once several minutes pass with no event. A single long tool call is enough to cause that silence. Wrap the read loop so that it reconnects until the turn has really ended, which an idle other than `requires_action` tells you. After each reconnect, read the session's event history to pick up whatever happened while you were away, since a call that waits on you may be in there.